**analyses/<NCT>/groups.json in Clinical Trial Forecast**

`analyses/<NCT>/groups.json` is the file that receives each checklist worker group's answer in the Clinical Trial Forecast skill of the anthropics/life-sciences repository. `<NCT>` stands for a trial's NCT id. The checklist belongs to the trial cards phase, which writes a fact card for each key trial from 24 items, and the card step's brief covers this file. After the answers are in it, the skill's tools write `analyses/<NCT>/items/*.json` and `groups/*.md`.